**Toolset defaults and per-tool settings in `anthropic_beta_agent`**

The Anthropic Terraform provider, which is in public beta, describes a Claude Managed Agents agent with the `anthropic_beta_agent` resource. One kind of entry in the agent's `tools` list is `agent_toolset_20260401`, and its settings come in two layers: a `default_config` for the tools as a group and `configs` for individual tools.

The default layer has two optional attributes. The Boolean `enabled` decides whether tools are enabled and available to Claude by default, and it is true when left unspecified. Deleting it from the configuration keeps whatever value is current, although editing or moving the list entry can reset it. The second attribute, `permission_policy`, controls whether tool calls are auto-approved or require confirmation, and its default is `always_allow`.

```terraform
tools = [{
  agent_toolset_20260401 = {
    default_config = {
      enabled           = true
      permission_policy = { always_allow = {} }
    }
  }
}]
```

The per-tool layer repeats the same two names. Under `tools.agent_toolset_20260401.configs.write`, the `write` tool accepts an optional `enabled`, which states whether that tool is available to Claude and overrides the `default_config` setting. It also accepts its own optional `permission_policy`, which governs approval of calls to `write`.

In both layers the policy has one shape. A `permission_policy` offers three optional nested attributes, named `always_allow`, `always_ask` and `auto`. Those three appear for the `write` tool, for the toolset's `default_config`, and also for custom tools declared under `tools.custom`.